Twice an hour, someone at a cosmetics retailer skims application logs to see whether the encryption key that the company manages for Claude still works. The team writes Python and wants Anthropic to call a URL instead.

Organization webhooks, a beta feature of the Claude API, send an event when your key management service keeps refusing a customer-managed encryption key and another when the key works again. The Python SDK registers the URL and adds the beta header:

```python
import anthropic

client = anthropic.Anthropic()

endpoint = client.beta.organization.webhooks.create(
    url="https://example.com/anthropic-webhooks",
    name="Key health",
    enabled_events=[
        "external_key.failed",
        "external_key.recovered",
    ],
)

print(endpoint.id)
```

An Admin API key can make this request. The `url` must use HTTPS on port 443 with a public domain name. The response holds the new endpoint's fields plus `signing_secret`, used to verify deliveries. Store it securely, since only create and replace-secret responses include it.